While creating a Claude Managed Agents session for a podcast-production assistant, a developer selects an environment and sees a warning that it blocks MCP servers. Her episode database sits behind an MCP tunnel (a Claude Platform research preview feature for private-network MCP servers), and she is tempted to tick the box that lets MCP servers through.

The recommended fix is to allow the host by name. In the Claude Console she clicks **Edit environment**, which opens the environment in a new browser tab. Under **Networking**, she adds the host from the server card's **Resolves to** line to **Allowed hosts**. The host looks like `wiki.abcd1234.tunnel.anthropic.com`, with her own subdomain and tunnel domain. She leaves the **Allow MCP servers** checkbox unchecked, clicks **Save**, and returns to the tab with the **Create session** dialog box.

Had no warning appeared below the **Environment** field, she could have moved straight to the next step.